The message `Cannot tell whether the resource exists` has two causes in the Anthropic Terraform provider on `platform = "bedrock"` (Claude Managed Agents on Amazon Bedrock). Either the AWS account doesn't have Claude Managed Agents in `aws_region`, or the Amazon Bedrock project in `workspace_id` doesn't exist. It stops a run that reads or deletes a resource, and the resource remains in Terraform state. Review both arguments and repeat the command. Reserve `terraform state rm` for a resource that's actually gone.